If Claude Code no longer offers to set up Chrome, you may have pressed Esc or picked **No, keep browser tools off** in a startup dialog, either of which switches **Enabled by default** off. The opposite choice, **Yes, use my browser**, switches that setting on and links the running session to the browser. Neither answer is permanent, since `/chrome` lets you revise it for future sessions. The dialog in question is titled "Claude in Chrome extension detected" and can show up when you launch `claude`.